`ant auth status` is the command to run when confirming that the `ant` CLI is set up for Claude Platform on AWS. The check matters because a missing workspace ID doesn't throw an error. Setup itself involves no client object: once `AWS_REGION` and `ANTHROPIC_AWS_WORKSPACE_ID` are set, `ant` commands are sent to Claude Platform on AWS. The one exception is `ant beta:worker`, which is not covered by this routing.

```
ant auth status
```